How long is the transcript kept after several agents finish coordinating in a Claude Managed Agents (beta) session? Until you delete it, because a session is a stateful resource. Multiagent orchestration isn't eligible for zero data retention (ZDR) unless it runs as self-hosted Managed Agents under Legacy ZDR. It isn't eligible for HIPAA either, which holds for every sub-feature of Managed Agents. These terms cover three endpoints: `/v1/sessions`, `/v1/agents` and `/v1/environments`.